**Compaction instructions and crop-and-zoom tools**

Compaction instructions and crop-and-zoom tools each fix a different loss of detail on Claude Fable 5.1. Compaction instructions tell the model what to preserve when it writes a client-side compaction summary, and they help when those summaries drop constraints, decisions, or exact details. Tools to crop and zoom belong in vision work, where they help when answers about charts and dense images miss detail.